**Worked example: how Stairwell turned an API response into a readable summary**

This walk-through follows the method that Ben Smith, VP of Engineering at the cybersecurity company Stairwell, described in Anthropic's case study. The results are Stairwell's own report, and the Claude model version is not specified.

**Starting point.** Stairwell's output had been hard for most people to read. Smith said, "We used to produce a list of results that only an expert in security with 20 years of experience could understand. But anyone else would need training and time to digest."

**Step 1: Take the API call results.** These responses were, in Smith's words, "pretty big," probably 30,000 to 40,000 characters.

**Step 2: Paste them into Claude.** The team did not describe the schema, meaning the structure of the response, to Claude.

**Step 3: Ask a plain question.** The request that Smith quoted was:

```
Can you summarize this in English?
```

**Result.** Smith's verdict was that Claude "does a really good job."

The example matches the three outcomes that the case study credits to Stairwell's use of Claude. Stairwell processes security data of 40,000+ characters, analyzes complex security data with minimal prompt engineering (little effort spent on crafting instructions), and converts technical findings into clear, actionable insights for teams of all experience levels.

Smith placed the value in reach rather than speed: "It's not about saving time but making the tool accessible to a wider audience."